To go through all the items of a Claude API list without tracking page boundaries, let the Anthropic TypeScript SDK do the fetching. List results arrive in pages, and the SDK loads additional ones automatically as iteration advances. This behavior is called auto-pagination, and you get it by iterating over the list call with `for await ... of`. The example counts message batches across every page:

```typescript
const client = new Anthropic();

let count = 0;
for await (const messageBatch of client.messages.batches.list({ limit: 20 })) {
  count++;
}
console.log(count);
```